While auditing a teammate's Claude Code hooks (scripts that run automatically at lifecycle events), Bogdan finds `exit 2` with an error message everywhere. He wonders why several of those messages never show up.

Some events can't be blocked and disregard the signal:

| Event | Behavior on exit code 2 |
| :- | :- |
| `StopFailure`, `Interrupt` | Output and exit code ignored, except `terminalSequence` |
| `Notification`, `Setup` | Exit code and stderr ignored |
| `InstructionsLoaded` | Exit code ignored |
| `DirectoryAdded` | Stderr goes to the debug log; the directory is already added |
| `MessageDisplay` | The original text is displayed |

Bogdan finds the missing `DirectoryAdded` messages in the debug log. For the `Interrupt` alert, he switches to the `terminalSequence` JSON field, which emits terminal notifications and is the one output honored on that event.